**Code review: a CI job that runs `ant apply`**

The pull request adds a job that uses the Anthropic CLI (`ant`) to manage a team's agents, vaults and deployments as code. `ANT_VERSION` is the team's own variable, read by an earlier install step.

```bash
ANT_VERSION=1.29.0
ant apply
```

According to the author's description, the deployment refers to its vaults by file path in `vault_ids`, and a follow-up change will hand the API key to `ant` as a command-line argument.

**Comment 1 (blocking): the pinned version predates the command.** `ant apply` was added in 1.30.0, released 2026-09-03. At launch it covered agents, skills, environments, memory stores and deployments. A pin at 1.29.0 is one release too early.

**Comment 2 (blocking): 1.30.0 would still fall short.** Vaults are part of this project, and `ant apply` gained vault management in 1.34.0 (2026-09-18).

**Comment 3 (blocking): file paths in `vault_ids` need a later release again.** Resolution of file paths in a deployment's `vault_ids` came in 1.41.0 (2026-10-14). This is the requirement that sets the pin.

**Comment 4: change the plan for the API key.** Since 1.27.0 (2026-08-26), the flags that pass credentials through argv, the command's argument list, have been deprecated. The same release added `--api-key-stdin` and `--auth-token-stdin`. This job authenticates with an API key, so `--api-key-stdin` is the matching flag for the follow-up.

**Revised job:**

```bash
ANT_VERSION=1.41.0
ant apply
```